The Lua LSP plugin for Claude Code, which connects Claude Code to the Lua Language Server, supports Lua 5.1 through 5.5 as well as LuaJIT. According to its listing in the Claude marketplace, the supported range begins at version 5.1 and ends at version 5.5, with LuaJIT named separately alongside those numbered versions.